**Estimating a part described only in words**

A customer sometimes describes a part in writing and sends no drawing. The `rfq-to-quote` skill in Claude for Manufacturing still builds an estimating model, following the C2 drawing build but reading from the text. Traceability comes from tagging every dimension and tolerance `reading_basis: from_text` and pointing `source_ref` at the file plus the line or paragraph it came from. Because text almost never states datums, those the build requires are marked `inferred` and put before the estimator at Gate 3. The output shows `origin: built_from_text` and `drawing_revision_priced_to: null`, and the route is called Path A.